**Claude Code v2.1.236 and the interface error exit message**

Claude Code v2.1.236 is the dividing line for how unrecoverable terminal interface errors are reported. Before that version, Claude Code exited after such an error without printing a message. From v2.1.236, it prints `Claude Code exited after an unrecoverable interface error (<error>).` on the way out, whether the classic or the fullscreen renderer was in use. To continue the conversation afterward, run `claude --resume` in the same directory.